**Q: I've been logging `apiUsage` from `get_context_usage()` as my session's total usage, and the numbers don't add up over time. Why not?**

It isn't cumulative. In the Claude Agent SDK for Python, the `apiUsage` key of `ContextUsageResponse` holds the usage from the latest API response, not a running total for the session. Reading it at the end of a long `ClaudeSDKClient` session tells you about the most recent response only. The key is also optional and its value can be `None`; it is declared as `NotRequired[dict[str, Any] | None]`, so handle both cases.

```python
def latest_usage(usage):  # a ContextUsageResponse
    api_usage = usage.get("apiUsage")
    if api_usage is not None:
        print("Latest API response:", api_usage)
```